**"sdk.dll not found" when running a Zoom Meeting SDK Windows app**

The error "sdk.dll not found" appears when running the app and means the SDK's DLLs were not copied to the output directory. According to the Zoom plugin's Windows reference in Anthropic's knowledge-work-plugins repository, the fix is to add a Post-Build Event to the Visual Studio project that copies the contents of the SDK's `bin` folder:

```cmd
xcopy /Y /D "$(SolutionDir)SDK\$(PlatformTarget)\bin\*.*" "$(OutDir)"
```